**Design note: storing permission results from Claude Managed Agents sessions**

This note describes a log with one row per tool-use event in Claude Managed Agents. Three columns capture the permission check: the outcome from `evaluated_permission`, the policy from `evaluation.type`, and the `reason_code` that the `auto` policy supplies for `ask` and `deny` outcomes.

**Policy and reason are free-form strings.** Clients are expected to cope with an `evaluation.type` or `reason_code` they have never seen. A strict enumeration would reject such a row, so the log stores whatever value arrives.

**Reason codes stay internal.** Values such as `high_risk` and `indeterminate` exist for program logic and audit records, which makes the log the right place for them. The interface shown to end users uses wording that the application writes itself.

**Older events get an inferred policy.** Events that predate the `evaluation` field have no such object. For these, an outcome of `"allow"` is logged as `always_allow`, and an outcome of `"ask"` is logged as `always_ask`.

**Permission and execution are separate for custom tools.** A custom tool is one that the application itself runs. On `agent.custom_tool_use`, `"allow"` hands the call to the application and says nothing about whether it has executed, so the log records execution only after the application has run the tool.

**Enabled tools are kept next to the log.** The agent here opts in to a short list, which is useful context when reading denials:

```json
{
  "type": "agent_toolset_20260401",
  "default_config": { "enabled": false, "permission_policy": { "type": "auto" } },
  "configs": [
    { "name": "bash", "enabled": true },
    { "name": "read", "enabled": true }
  ]
}
```

Placed in the `tools` array, this entry disables the toolset by default and turns on only `bash` and `read`.